**I'm new to the Claude Code CLI. How do I get to the screen that lists all my sessions?**

That screen is called agent view, and there are two ways to open it. If you are already inside a Claude Code session, any session, press the left arrow key. The other route is to run this command in the CLI:

```
claude agents
```

Both lead to the same place: one list of every session you have, whether it is running, waiting on you, or done. Agent view was announced by Anthropic on May 11, 2026 as a research preview.